Two prompts sent to the same model can come back at very different lengths: a brief reply for a simple lookup, and a much longer one for an open-ended analysis. With Claude Opus 4.8 this variation is expected. The model has no set verbosity to default to, and it decides how much to write from its own estimate of the task's complexity.